**Q: Claude Enterprise, own encryption key. Which products besides chat are covered? CLI? Outlook?**

Both are. With a customer-managed encryption key (CMEK) on Claude Enterprise, your key encrypts data from these products:

* Claude Code on the CLI, including message content
* Cowork in Claude Desktop
* Office agents, including Claude for Outlook
* Claude in Chrome
* Claude Science, which is in beta

Scheduled tasks in the unified Claude experience, the experience that brings chat and Cowork together, are covered too. For each task, your key encrypts the name, the instructions and the content of its runs.